**Q: I'm new to all this and haven't hooked up Gmail yet. What happens if I ask Claude to review a contract from my email using the Small Business plugin?**

Claude is instructed to ask you for the file. The contract-review skill in Anthropic's Small Business plugin has a fallback that covers two situations: Gmail is not connected, or the search turns up no matching attachment. In either case, the skill's gmail-fetch.md reference file gives Claude this message to use:

```
"I didn't find a recent contract attachment in Gmail — can you forward it or attach the file directly?"
```

Your two options at that point are the ones named in the message, which are forwarding the contract or attaching the file itself.